More than 10,000 hours of engineering work can go into one database migration before a single workload is validated. The hours add up because thousands of stored procedures must be translated individually, about four hours apiece, when a company leaves a legacy commercial database for a modern open-source database on AWS, and few engineers know both platforms well. Faced with that cost, many customers put migration off altogether while their technical debt compounded. These figures come from Anthropic's case study on Caylent, the AWS cloud consultancy whose customers faced the problem.